**How do I put a directory group on a seat tier in Claude for Government? Does it only affect new hires, and can I edit it later?**

On the Group mappings page of the organization admin portal, which appears once your tenant has directory provisioning set up, choose the group, choose the seat tier (the named access level that sets Claude models and usage limits), and click **Add**. It isn't limited to new hires: the group's members are moved to that tier, and that includes existing users. A group can be mapped to one tier at most. To switch a group to a different tier later, click **Remove** on its current mapping and then add a new mapping with the tier you want.